**A clean validation report, but the plugin still failed to sync**

*Validation came back `valid: true` with no plugin errors. I took that as a guarantee that our marketplace would synchronize fully. One plugin got skipped anyway. Bug?*

That can happen without any bug. Marketplace validation in the Plugins API (Claude Enterprise organizations) performs only the content checks that a synchronization begins with. It does not run a content scan.

Because of that, a plugin that has no errors in the report may still fail or be skipped during the real synchronization. One example is a plugin with files that the scan cannot check: validation raises no error for them. Read `valid: true` narrowly. It says that `marketplace.json` is well-formed and that `plugin_errors` is empty, and it makes no promise about the later stages.